A team that accepts every minor release of its C# client for the Claude API, trusting that only major releases can break code, is assuming more than the package promises. Some backward-incompatible changes may arrive under a minor version number, namely those that touch undocumented internals and those unlikely to matter to nearly all users. This is the versioning policy of the Anthropic C# SDK, the `Anthropic` package on NuGet, which keeps to Semantic Versioning (SemVer) conventions in general but reserves those two exceptions.